**AWS SigV4 credential type in Claude Tag**

**AWS SigV4** is a credential type in the Claude Tag custom connector form. It is meant for AWS service APIs on `amazonaws.com` endpoints that require Signature Version 4 signing, such as S3, Lambda, and DynamoDB. The type doesn't cover an API Gateway custom domain or a non-AWS API that uses Signature Version 4, because requests to those can't be signed.